**Reviewing edits one change at a time, and other VS Code tasks in Claude Code**

Accepting some parts of Claude's proposed edit while rejecting others became possible in VS Code on September 17, 2026, through buttons placed beneath every change in the proposed-change diff tab. To read, correct or remove a saved memory, users could work within the Memory dialog. A message could consist of an attached image alone. If the list of MCP servers did not load, its dialog offered Retry. These features came to the VS Code extension with Claude Code 2.1.275.